**Q: Android SDK levels for Zoom's React Native meeting wrapper: min 26, target 35, right?**

Yes, those are the numbers. The partner-built Zoom plugin for Claude, found in the GitHub repository anthropics/knowledge-work-plugins, has a React Native setup guide in its Meeting SDK skill. For `@zoom/meetingsdk-react-native`, the React Native wrapper around the Zoom Meeting SDK, it gives the Android baseline from the docs as:

```
minSdkVersion = 26
targetSdkVersion = 35
```

The guide lists this baseline among the documented support boundaries, next to React Native support currently documented up to `0.75.4` and the current lack of Expo support.